The `agent` argument of a deployment in the Anthropic Terraform provider names the agent that the deployment points at. Moving deployments to a new agent without archiving them takes two applies. For the first, add a resource block for the new agent, point each deployment's `agent` argument at it, update `version` if the argument sets one, and turn off deletion protection on the old agent. Once that apply succeeds, delete the old agent's resource block and run the second apply.